"This probably has been solved somewhere else, so I should go there to investigate" is how Yoav Orlev of Base44 summed up a line of reasoning he said his team hadn't seen so often in other models. It appeared during a change to the harness behind Base44's in-app agent: the stuck model looked in another part of the codebase and returned with a working fix. The model, per Anthropic's July 2026 story, was Claude Fable 5.